**Carrefour plugin for Claude: which tools does it expose?**

Eight. The Carrefour plugin's listing in the Claude marketplace names these tools:

- `set_pickup_mode`
- `search_store`
- `set_store`
- `auto_select_delivery_location`
- `get_user_info`
- `search_products`
- `search_multiple_products`
- `add_to_cart`

Judging by their names, four concern the store and how the order is received (`set_pickup_mode`, `search_store`, `set_store`, `auto_select_delivery_location`), one retrieves user information (`get_user_info`), two search for products (`search_products`, `search_multiple_products`), and one adds items to the cart (`add_to_cart`). According to the listing, the user finalizes the order on the Carrefour.fr website.